An internal tool at a wedding photography marketplace emails each person a recap of their Claude Code day. Most recaps go out fine, but a few usage records carry a key name where the developer expected an address.

How someone authenticated decides what the Claude Code Analytics API puts in `actor`, the field identifying who performed the actions. OAuth users, the most common kind, appear as `user_actor` with `email_address`. Users who authenticate with an API key appear as `api_actor` with `api_key_name`. This Python function branches on the type:

```python
def actor_label(record):
    actor = record["actor"]
    if actor["type"] == "user_actor":
        return actor["email_address"]
    return actor["api_key_name"]
```

To email recaps for `api_actor` records, the tool needs its own table linking key names to owners. One actor can have several records per day, so add them up before sending.